**I'm about to draft my first cease-and-desist with the claude-for-legal ip-legal plugin. What will it ask me first?**

After loading your practice profile, send mode (`/ip-legal:cease-desist --send`) begins with Step 1, identifying the right you are asserting, and asks in one batch. For a trademark, it wants to know whether it is registered and where (USPTO, EUIPO, UKIPO or a national office), with the registration number and classes, or whether it is common-law-only, with first-use date and geographic scope. For a copyright, it asks for title, registration number and date, or whether the work is unregistered. If both apply, you identify each. Registered rights are cited by number, and common-law rights get a paragraph of first-use evidence.